The `# TODO: confirm with owner` marker appears in `thresholds.md`, the cutoff file of the business-pulse skill in Anthropic's Small Business plugin. Any threshold carrying it should produce a note at the top of the first pulse, the skill's status report, so the owner knows to tune that value. The green cash runway line is one marked threshold:

```
- 🟢 ≥ 6 months  # TODO: confirm with owner
```

The monthly revenue target used for pipeline coverage carries a similar marker.